**Adaptive thinking at both ends of a tool call**

Adaptive thinking in the Claude API can show up at two points in a tool loop. It appears before the first call when the request calls for it, and after a tool result when the result calls for it. The second behavior holds on every model that has adaptive thinking. Extended thinking, which is deprecated, follows a different pattern: it always appears before the first call, and it appears after a tool result only with a beta.